# How to revise, convert and share a /pre-meeting prep document

These steps apply to the `/pre-meeting` skill in Anthropic's Claude for Financial Advisors plugin, which prepares a document for a client review meeting.

1. **Start from the markdown.** Markdown is the first-pass deliverable. The skill creates .docx or .pdf only on request, because those formats are materially slower.

2. **Accept the follow-ups you want.** Claude is instructed to run only the further analytics reads or research topics you accept, and to fold the results into the file you already have: Portfolio Review's Further reads block, or Talking Points where they belong there. You should not get a second document or a section tacked onto the end. Declining or not answering leaves the document as written, with nothing marked pending.

3. **Ask for a conversion if you need one.** Conversion goes through the docx skill. Where it is truly unclear, Claude asks once, before generating the file, whether it should cover the latest analysis only or everything in the session. Each research-platform article's title stays linked to its `source_url`, as in the markdown.

4. **Check the voice before you screen-share.** The file should read in your voice or in none, in client-friendly language, with Claude never appearing as "I", "me" or "my", talking points included. That standard applies even to a document that never reaches the client, since others may read it without the conversation. Claude's closing chat message falls outside the rule.

5. **Run client-facing excerpts through `/compliance`.** The skill has Claude recommend this step first whenever the document or an excerpt will be shared with the client. The file carries client data, so it is meant to contain only what the meeting needs.